Priya supports several Slack teams, and this week three people forwarded her different failures: one request sat queued, one said a container never connected, and one complained about a setup script. In each case Claude stopped before touching the task, and she wants a way to sort the reports.

All three are Claude Tag session start errors, which appear before any work begins. Some are transient and clear on retry, such as "Session failed to start: the session container never connected — please try again", where mentioning Claude in the same thread is enough. The rest point to capacity or to environment configuration. "Still waiting for available capacity" concerns the compute that runs the session, while a failed setup script belongs to the environment and must be fixed before a retry. Priya reads the wording first and changes settings only when the message points at them.